**Can heavy activity in my other Claude Managed Agents sessions halt a thread in this session's workflow run?**

Yes. Apart from the per-model Messages API rate limits, the server limits how much all of your organization's sessions do each minute, so every session contributes to the total. A thread in a workflow run (an agent-written multi-agent program, under the dynamic workflows beta) that meets this limit stops. Look on that thread's own stream for a `session.error` whose message names a rate limit.

Give it a minute, then ask the agent to continue. Sessions with async tools behave differently: when a tool call meets this limit, the server retries the call instead.